Check A4 of Anthropic's binder-gauntlet skill is the consensus rule for validating designed protein binders. It tells Claude to state the rule before looking at results and to apply it uniformly. The skill's example is that every independent predictor run, with at least one held back from selection, reproduces the designed pose at DockQ ≥ 0.49 (a pose-agreement score) and gives interface confidence in the range of the positive controls. The skill adds a warning: once the check has been used for selection, it is no longer independent.